With a demo due after lunch, a developer at a bicycle repair chain needs the shortest C# program that gets any reply from Claude. Booking-assistant logic can come later.

The Anthropic C# SDK's minimal request fills three properties on `MessageCreateParams`. `Model` accepts a plain string, here `"claude-opus-5-6"`. `MaxTokens` is set to `1024`. `Messages` uses collection syntax and holds one `UserMessageParam` whose `Content` is a string. The object goes to `await client.Messages.Create(...)`, the non-beta path of the Claude API, so the types come from `Anthropic.Models.Messages`.

```csharp
using System;
using Anthropic;
using Anthropic.Models.Messages;

AnthropicClient client = new();

var message = await client.Messages.Create(new MessageCreateParams
{
    Model = "claude-opus-5-6",
    MaxTokens = 1024,
    Messages = [ new UserMessageParam { Content = "Hello, Claude" } ],
});

Console.WriteLine(message);
```

This compiles as-is as the `Program.cs` of a project made with `dotnet new console` and `dotnet add package Anthropic`.